**Our image-heavy chat on Claude Haiku 5.5 removes old screenshots once the payload hits a size cap. That's not really an edit, is it?**

It is one. Claude Haiku 5.5 has preserved thinking, so earlier `thinking` blocks stay valid only while the conversation before them matches what was sent originally. Dropping media because of a size cap changes that conversation. The same goes for other client-side shortening: truncation, client-side compaction, and trimming old tool results later. The reasoning after the edit point is lost, or the request fails.

The Claude API's own threshold compaction and context editing never count as edits. The check compares the conversation as your client sent it, so reductions the API makes itself don't affect the match.